Rafael, an associate covering utilities, has to show how a company borrows, pays lenders back, sells shares and pays shareholders, and how much money it holds once the year is over.

The bottom of the cash flow statement template in the initiating-coverage skill covers all of this. The template is in Step 5 of Task 2, and the skill is in the equity-research plugin of Anthropic's financial-services repository.

```
FINANCING ACTIVITIES
Debt issuance
Debt repayment
Equity issuance
Dividends paid
Other financing

Cash from Financing

NET CHANGE IN CASH

Beginning Cash
Ending Cash
```

Five rows make up financing activities: debt issuance, debt repayment, equity issuance, dividends paid and other financing. Debt repayment and dividends paid are shown in parentheses in the template. After Cash from Financing, the statement finishes with net change in cash, beginning cash and ending cash, giving Rafael the year-end figure.